A banner in Claude's repository list tells Arjun, a backend contractor, that he has to authorize single sign-on (SSO) before he can see a client's private code. He doesn't know where that setting lives.

For Claude's GitHub integration, the authorization is done on GitHub:

1. Go to github.com/settings/applications and open the Claude entry.
2. Under Organization access, click "Grant" next to the relevant GitHub organization.

The label on the button tells Arjun whether he can finish alone. If it reads "Request" instead of "Grant", he doesn't have permission to authorize the Claude app himself. In that case a GitHub organization admin must approve his request from the organization's OAuth application policy settings. Each user has to authorize the app separately for an organization that requires SSO, and GitHub hides that organization's private repositories until the authorization is in place.